A stadium's fan-help assistant uses Priority Tier on the Claude API. Before a concert, its engineer wants an alert for when priority capacity runs low, but the existing monitor parses only headers that begin with `anthropic-ratelimit-`.

Priority Tier has its own set of six response headers, which apply to Priority Tier only:

```
anthropic-priority-input-tokens-limit
anthropic-priority-input-tokens-remaining
anthropic-priority-input-tokens-reset
anthropic-priority-output-tokens-limit
anthropic-priority-output-tokens-remaining
anthropic-priority-output-tokens-reset
```

Input and output are reported separately, with the same three suffixes. A `limit` header holds the maximum number of Priority Tier tokens allowed within any rate limit period. A `remaining` header holds the Priority Tier tokens left before rate limiting, rounded to the nearest thousand. A `reset` header holds the RFC 3339 time when that limit is fully replenished.

The alert can compare each `remaining` value with its matching `limit`, once for input and once for output.